**A status update without chasing anyone**

A product manager at a dog-grooming chain keeps messaging the IT contractor to ask whether Claude is ready for the appointment-reminder project. The contractor is slow to reply, but he did send a screenshot of the Claude page in the Google Cloud console.

The button in that screenshot gives the answer. For Claude Models on Google Cloud (Anthropic managed), its label reflects the state of the project's Anthropic organization:

| Label | Meaning |
| --- | --- |
| **Activate** | Clicking it begins setup. |
| **Finish Setup** | The organization exists, but setup isn't complete. |
| **Open Claude Console** | The organization is active. |

The screenshot shows **Finish Setup**, so the manager has a specific request to make: an administrator has to complete the organization details form.